**Only rough numbers and no spreadsheet at hand**

A person who knows only an approximate total and a ballpark percentage for each main spending category already has enough to compare financial futures. Precision isn't required, since the goal is to compare the shape of each outcome and not to produce a budget. Those figures go directly into the chat prompt in the Claude app, with nothing attached, and Claude uses them as the context for its side-by-side budget scenario charts.